**Q: We use Mercury for more than plain transactions, and I'm wondering how far the Claude plugin reaches. Does it have anything for cards, invoices or the people we pay?**

All three areas have tools in the Mercury plugin listed in the Claude marketplace. For the people you pay, which the tool names call recipients, there are `getRecipients` and `getRecipient`. Cards and credit are covered by four tools: `listCards`, `getCard`, `getAccountCards` and `listCredit`. Invoices have `listInvoices` and `getInvoice`.

The marketplace page notes that Anthropic does not control which tools developers make available and cannot verify that they will work as intended or that they won't change.